**Where should I look for the sensitivity label on a PDF added to a project?**

Look in the Activity Feed. For project files, the Claude Compliance API always leaves `purview_sensitivity_labels` absent or `null` in file metadata and chat messages, even when the file carries a Microsoft Purview label. Activities such as `claude_project_file_uploaded` and `claude_project_document_uploaded` can include the field, so the feed might show your PDF's label, though that isn't guaranteed.

Word and PowerPoint files in a project on claude.ai are an exception. They reach Claude only as text and have no labels in the feed either. Labels are in beta for Claude Enterprise, and some organizations, such as those with zero data retention, don't get them.